Work reaches a logistics company's product owner in three ways: a dispatcher suggests an improvement, a support agent files a ticket, or an alert reports an incident overnight. He wonders whether each needs its own intake process.

In the AI-native SDLC playbook from Anthropic's Claude Academy, all three routes lead to the same artifact. That artifact is intent.md, the Markdown proto-spec that kicks off software development. It can start when a person has an idea, when a ticket is filed, or when an incident surfaces through an alert, a route that connects to Stage 6: Maintain.

The origin does not change the check that follows. Whether an event trigger or a person started it, the product owner reviews the agent-written intent.md and corrects it before it is committed. The dispatcher's suggestion and the overnight incident therefore both pass his review.